After a small pilot that automated one internal process, a startup's chief technology officer must decide what to try next. He wants to see the order in which a larger company expanded its use of AI.

CRED, a fintech platform in India, went in two steps, as Anthropic's customer story describes. First, the team saw success using the Claude API, the programmatic interface to Claude models, to help automate parts of its design automation suite. After that success, it went through testing to implement Claude Code. Claude Code is Anthropic's command line tool that enables developers to delegate coding tasks directly from their terminal. The sequence was therefore API automation, then testing, then Claude Code in the development process. The officer's pilot resembles CRED's first step, and a test of Claude Code would correspond to its second.